The programme for a teachers' virtual conference keeps shifting. Organiser Rafael adds workshops, cancels others, books seats for invited guests, writes audience polls and assigns interpreters, and he wants his planning tool to apply those edits in Zoom Events.

According to the Zoom plugin's classic scopes reference in Anthropic's knowledge-work-plugins repository, the OAuth permissions for this are `zoom_events_sessions:write` and `zoom_events_sessions:write:admin`. Both are described as "View and manage event session information", and both list the same eight APIs.

Create a session, Update a session and Delete a session handle the programme itself. Add session reservations and Delete session reservations handle the guest seats. Create or update session polls covers the polls, and Create or update session interpreters covers the interpreters. Update session livestream configuration changes how a session is set up for livestreaming.